Anthropic's Claude Academy tutorial for nonprofits uses Claude to draft parts of a one-page AI use policy. An Owner opens the organization's Claude account, pastes in anonymous staff check-in answers, and asks for three things. The first is a set of short encouraged, ask-first and not-permitted lists. The second is a suggestion of which connectors to approve first and which to hold. The third is a three-sentence "you said, we decided" paragraph showing staff how their input shaped the policy. The Owner reviews the output with the policy's signer, the leader who approves it, before any of it goes in the policy.